# Prompt review: asking Claude Cowork for a campaign brief

A colleague's first attempt read, "Write a campaign brief from these notes." The working folder shared with Claude Cowork held the strategy notes, a brief template and the brand guidelines. Here is the suggested replacement, followed by review comments.

```
Turn the strategy notes into a formatted campaign brief: objective, audience, key message, channel plan, timeline, and success metrics. Then build a short deck from the brief to walk the team through at kickoff. Keep the voice consistent with our brand guidelines.
```

**First sentence: the sections are named.** The original left the structure open. Listing objective, audience, message, channels, timeline and metrics at the start gets a brief that follows the team's template. Reviewers are spared a generic outline that they would have to remap.

**Second sentence: two deliverables in one request.** "Build a short deck from the brief" produces the kickoff slides in the same pass as the brief, so the two tell exactly the same story.

**Third sentence: the style guide is cited.** The words "consistent with our brand guidelines" refer Claude to the guidelines file in the working folder. Headlines and copy come back in the brand's voice instead of reading like a template.

**Optional improvements.** Two additions can raise the quality of the draft. Putting an example you like into the folder lets Claude match its structure and voice. Appending "draft three versions with different angles" gives you a choice: keep the strongest version, or combine the best lines from each.